An administrator who wants to investigate incidents, audit security configurations, troubleshoot connectivity problems, or create and manage policies on the Zscaler cloud security platform can find a plugin for that work in the Claude marketplace. Its scope is the whole Zscaler ecosystem. The plugin is named Zscaler, and its page is at claude.com/marketplace/plugins/zscaler.